**I'm comparing marketplace plugins by the tools they expose. Which ones does the Spotify plugin for Claude list, with exact names?**

The Spotify plugin's page in the Claude marketplace on claude.com lists six tools, in this order:

```
create_playlist
get_currently_playing
search
add_to_library
fetch_tracks
Remove_from_library
```

Five of the names are written entirely in lowercase, while `Remove_from_library` appears with a capital R. The page gives the tool names only, without parameters or a description of each one. It describes the plugin's capabilities separately: playing requested songs, artists, albums or playlists in Spotify, finding podcasts and audiobooks, making personalized playlists from a described vibe for Spotify Premium listeners, and seeing where Spotify is playing and switching devices.